Advanced is the top tier in Anthropic's guide "Zero Trust for AI agents", aspirational for most organizations and a baseline for those with high-risk deployments or stringent regulatory requirements. For input sanitization, it consists of multi-layer validation with constitutional classifiers and spotlighting. The guide's implementation steps are to run multiple detection methods in sequence, use AI-based classifiers trained on adversarial examples, and apply spotlighting techniques that clearly delimit untrusted content.